Suppose a repository sets `permissions.defaultMode` to `acceptEdits` in its project settings, and a teammate opens it in the Claude Code VS Code extension. That value won't determine how the conversation starts, because the extension skips both project files, `.claude/settings.json` and `.claude/settings.local.json`, when choosing the starting permission mode. A teammate who wants VS Code conversations to begin with file edits auto-approved can set `claudeCode.initialPermissionMode` to `acceptEdits` in VS Code user or remote settings.